Samuel, a product manager, has read through the Claude Cookbook notebook "Low latency voice assistant with ElevenLabs" and played its audio clips. Before a planning meeting he wants to speak to the assistant himself and hear how a live back-and-forth feels.

The notebook's cells demonstrate the steps and streaming optimizations, using a generated audio clip as input. The fully functional assistant is a separate Python script, started from a terminal with one command:

```
python stream_voice_assistant_websocket.py
```

The script records from Samuel's microphone until he presses Enter. ElevenLabs speech-to-text transcribes what he said, Claude streams a reply with the conversation history in view, and WebSocket-based text-to-speech speaks it through an audio queue built for gapless playback. The conversation runs in a continuous loop, so he can ask follow-up questions.